**The `/diff` pane in Claude Code runs external processes, I gather. I'm assuming it could stage or commit things in my repo behind the scenes. Is that so?**

No. The Claude Code `diff` mod, the plugin that draws the `/diff` pane, calls `$.process.run` for one program only, git, and it runs git read-only. Here `$` is the engine object that a mod's hooks receive as their first argument, and `process.run` is the call that starts a process. The git commands it uses to fill the pane include `git rev-parse`, `git diff --numstat` and `git ls-files`. Apart from running git, the mod's version-control calls on `$` are `vcs.detect`, which it asks at session start for the git root that its directory is under, and `vcs.diff`.